**Q: What sections are in the finished plan from Common Room's generate-account-plan?**

A: The output template in the Common Room plugin's `generate-account-plan` command opens with the title "Account Plan: [Company Name]" and then lists eight sections in order:

1. Executive Summary
2. Account Overview
3. Stakeholder Map
4. Engagement Analysis
5. Recent News
6. Opportunities
7. Risks
8. Prioritized Action Items

Recent News is conditional. It appears only if a web search was run, and the findings in it come with their sources and dates. The template marks it this way:

```
### Recent News [If web search was run]
[Web search findings with sources and dates]
```